A team running a trivia game generator saves every Claude API response as a test fixture. Their Go code builds each fixture by copying fields one at a time from the response struct into a map and encoding the map. Any property they forget to copy is missing from the saved file.

The Anthropic Go SDK provides the whole response as a raw JSON string through one method, `RawJSON()`, called on the response struct. A response struct is the typed value that an API call returns.

```go
message, err := client.Messages.New(context.TODO(), params)
if err != nil {
	panic(err)
}
fixture := message.RawJSON()
```

Here `params` is an `anthropic.MessageNewParams` value. The team writes `fixture` to disk in place of the hand-built map. Because `message.RawJSON()` returns the complete response, it is also a way to read undocumented properties.